Cancel a Dream on Claude Platform on AWS is a POST to the regional `aws-external-anthropic` host, signed by curl through `--aws-sigv4` and `--user`. It stops a `pending` or `running` dream, the asynchronous memory-store job of the research-preview Dreams API. The request also sends a session token, a workspace ID, and the version and beta headers.

```bash
curl https://aws-external-anthropic.$AWS_REGION.api.aws/v1/dreams/$DREAM_ID/cancel \
    -X POST \
    -H 'anthropic-version: 2026-10-21' \
    -H 'anthropic-beta: dreaming-2026-04-21' \
    --aws-sigv4 "aws:amz:$AWS_REGION:aws-external-anthropic" \
    --user "$AWS_ACCESS_KEY_ID:$AWS_SECRET_ACCESS_KEY" \
    -H "x-amz-security-token: $AWS_SESSION_TOKEN" \
    -H "anthropic-workspace-id: $ANTHROPIC_AWS_WORKSPACE_ID"
```